**Q: I added `managedMcpServers` to `~/.claude/settings.json` on our developers' laptops and none of the MCP servers show up in Claude Code. What did I miss?**

The key is in a place where Claude Code ignores it. `managedMcpServers` gives every user a set of remote MCP (Model Context Protocol) servers, and Claude Code reads it only from an admin source, such as server-managed settings or a managed settings file. It is ignored in user, project, and local settings files, and in the per-user Windows registry (HKCU), because users can edit those locations. Move the key into an admin source such as `managed-settings.json`. Placement is one of the first things to check when provided servers don't arrive. The key also requires Claude Code v2.1.259 or later, and earlier clients ignore it.